**Searching the Claude Code docs with current names**

A search of the Claude Code docs should use a feature's current name, even when a blog post, a community thread or an older doc used another. Search for non-interactive mode in place of headless mode, cloud session in place of web session, and skills in place of custom commands. Likewise, commands replaced slash commands, cloud scheduled tasks replaced routines, usage credits replaced extra usage, and the Agent tool replaced the subagent-starting `Task` tool. The replaced words are Claude Code's deprecated and renamed terms.